**Where does my `maxLength` rule actually get enforced with Claude structured outputs: on the API side or on mine?**

On your side, and only under one condition. Most Claude SDK helpers remove unsupported constraints such as `maxLength` and `minimum` from the schema they send, leaving them as text in field descriptions. The constraints survive in your original schema, and a helper that validates responses compares each response with that original, every constraint included. A field declared with `minimum: 100`, for instance, is checked against `minimum: 100` in your own code.

The condition matters: this check takes place only if the helper validates responses. With a helper that doesn't, that step never runs. The Java SDK follows a different path, since its local schema validation rejects unsupported constraints.